**Annotated Quotations: Gunjan Patel on Claude, Google Cloud and Software Development**

Gunjan Patel is the Director of Engineering quoted in the customer case study on Palo Alto Networks' use of Claude on Google Cloud. Four of his statements follow, each with its context.

**On late defects.** "If a bug is found later, that's what costs money and reputation and customers are not happy." This remark explains why the company concentrated AI on early development, after its map of the software delivery process showed that the most critical issues emerged in initial development.

**On Anthropic.** "Anthropic prioritized safety and security a lot more than other LLMs. They discuss security and safety implications in every meeting. As the largest cybersecurity company, that's a big deal for us." LLMs are large language models. The comparison is Patel's own judgment, given as a reason his team picked Claude after evaluating multiple AI solutions.

**On deployment.** "The SDK to integrate provision throughput was seamless. We just changed the endpoint and it just worked." He was describing the software development kit used to set up provisioned throughput on Google Cloud.

**On the future.** "Software development lifecycle was designed before the AI era, and our CEO's hypothesis is that it's going to change." Patel went on to say that the company probably won't have all the current stages and complicated software development processes. When the case study was written, his team was mapping out how AI will reshape those processes.